The initiating-coverage skill's quality checklist, found in the equity-research plugin of Anthropic's anthropics/financial-services repository, fixes the format of four charts in an initiation report. Revenue by product is a stacked area chart. Revenue by geography is a stacked bar chart. DCF (discounted cash flow) sensitivity is a 2-way heat map with color coding. The valuation football field is a horizontal bar chart.